While reviewing a run, a cloud engineer named Devraj notices that the agent pushed server code containing only placeholders and had not yet written the real logic. He wonders whether it stalled.

That pause matches the build order in `prompts/BUILD_PLAN_TEMPLATE.md`, from the archived anthropics/riv2025-long-horizon-coding-agent-demo repository. The template splits the backend work in two:

```
Phase 2a: CDK infrastructure + stub Lambda handlers → commit & push
Phase 2b: Wait for CI/CD deployment, then implement full handlers
```

In Phase 2a the agent writes the CDK infrastructure, the code that defines the AWS resources, together with stub Lambda handlers, then commits and pushes. In the repository's pipeline, `deploy-infrastructure.yml` runs `cdk deploy` for backend resources. Phase 2b begins with waiting for the CI/CD deployment, and the full handlers are implemented only after that. Devraj is looking at the boundary between the two phases.